**Q: I've always done the add, restart, then remove routine for Claude Desktop's `sshHostAllowlist` from our bootstrap server. That's still mandatory, isn't it?**

Not on Claude Desktop 20.24353.0 or later. There you can replace an entry in the list of allowed SSH hosts in a single change, and an open app applies it without a restart. One condition matters: make no other change that needs a restart at the same time. If you do, the app removes the old entry at once but adds the new entry only at that restart. On earlier releases, for a list delivered by a bootstrap server or the admin console, keep adding the new entry first and removing the old one after the app has restarted.